**The visual scaffold key in `k12-lesson-plan-creation` math lessons**

The visual scaffold in a math lesson under Anthropic's `k12-lesson-plan-creation` skill is registered in `lesson.json` as its own `shared` key, for example `shared.hundreds_chart`, `shared.prices_table` or `shared.tape_diagram`. It is a `data_table`, `number_line` or `fill_table` block, pulled into the lesson plan next to the rationale. It goes on the student page only when students work with it. A worked reference table that the teacher uses to structure the mini-lesson stays teacher-side.